**What exactly is Shippo? I keep seeing the name next to Claude and can't tell if it's a carrier.**

Shippo is multi-carrier shipping software. It sits between a business and the companies that move parcels, and it lets e-commerce businesses, marketplaces, and platforms connect to shipping carriers around the world from one API. The carriers it names are USPS, UPS, FedEx, and DHL, along with 40+ more. The name turns up next to Claude because Shippo has a connector in the Claude marketplace, which brings that same multi-carrier shipping to Claude.